**HIPAA Compliance checkmark in Claude organization settings**

The checkmark in the HIPAA Compliance section of Claude organization settings confirms that an Enterprise organization has been configured to process protected health information (PHI) through Claude in accordance with HIPAA. If it isn't there, HIPAA isn't enabled. The checkmark doesn't mean that Claude Code or Cowork is under the Business Associate Agreement (BAA). For that, the Primary Owner must also apply the HIPAA configuration to Claude Code (local mode), which runs in the terminal and Claude Desktop's Code tab, and Cowork (local mode), which runs in Claude Desktop.